# Briefing: why HubSpot took up Claude Cowork

**The company.** HubSpot is an agentic customer platform that helps marketing, sales, and customer service teams drive growth. In a Claude customer Q&A, nine of its product and marketing leaders described how their teams were scaling Claude Cowork. The Q&A gave two headline results: hundreds of marketers were using Cowork across HubSpot's marketing organization, and multi-week internal builds had been compressed to three hours.

**The starting point.** Chloe Tambe, Director of AI Transformation, said the Marketing team already relied heavily on Claude before Cowork appeared. Individual chats, shared projects, artifacts and integrations were part of daily work. For that reason, she said, the team skipped the question of whether to try Cowork and asked "how fast can we go further?"

**What marketing wanted.** Tambe named automation as the draw. Her organization has hundreds of marketers in very different jobs, and their administrative load is real. Cowork lets tasks be scheduled and run even when people are offline, which in her account removes busywork so that staff can focus on being marketers.

**What Central AI needed.** Kathie Lui, Product Manager for Central AI, had a narrower problem that she called connector sprawl. While Cowork rolled out across the company, requests to add new tool integrations reached her as ServiceNow requests and Asana tickets. At the same time she was answering questions in Slack, tracking approvals in Google Sheets and coordinating with the security review team. She described this as the same kind of work happening in four different places, and said Cowork was "the first tool that could sit on top of all the others."